**Two situations that hide a `/config` row in Claude Code**

Suppose a project settings file sets `idleCompaction`. That value overrides your user settings, as one in local settings, managed settings, or the `--settings` flag would, and the fix is to edit the key where it's set. Or suppose you run a version before v2.1.314 somewhere Claude Code can't fetch Anthropic's feature flags. Idle compaction, which summarizes long conversations while you're away, then doesn't run at all. Either situation explains why `/config` on v2.1.302 or later shows no **Idle compaction** row.